**Briefing: What the Insight Timer Listing Claims and Names**

*Subject.* Insight Timer, as presented on its page in the Claude marketplace.

*Audience size.* The figure given for Insight Timer's use is 32 million people worldwide. The number comes from the marketplace listing.

*Library.* According to the same listing, Insight Timer is home to the world's largest free library of five kinds of material: meditation, sleep tracks, breathwork, music, and spiritual talks.

*Example needs.* The listing opens its account of the Claude connection with a question to the reader: "Want to wind down before bed, calm pre-meeting nerves, or find a Yoga Nidra session for tonight?" Two of these examples describe a situation, bedtime or an upcoming meeting, and the third asks for a particular kind of session.

*Promised response.* For requests like these, the listing says that a user only has to ask and Claude will surface the right tracks, teachers, or talks. This is the listing's description, and it is not tied to a named Claude model version.

*Tools.* Under the heading "Tools", the Insight Timer page gives exactly two names:

- `search_content`
- `send_event`

Each appears as a name only. The page supplies no parameters or descriptions for `search_content` or `send_event`, so its prose about asking for tracks, teachers, and talks is the available account of what users can do.